Data loss prevention (DLP), eDiscovery and identity tools are among the products that can receive Claude data. So are tools for SASE, data security, SIEM and security operations, AI security posture management, and AI observability and telemetry. Across these eight categories, Anthropic's Claude changelog counts over 100 security and compliance tools, all of which integrate through the Claude Compliance API.